# Briefing: the SuperMe plugin for Claude

**What it is.** SuperMe is a plugin listed in the Claude marketplace on claude.com. Its tagline is "Think it through with the people who've done the work." The listing says that the plugin brings perspectives from top operator profiles across three areas: product, growth and marketing.

**What the listing promises.** A user asks for advice, ideas or feedback. According to the listing, what comes back is constructive pushback, key context and relevant trade-offs, debated in real time by the actual people who have done the work. The listing contrasts this with receiving just a single, summarized chat response. This account of the experience is the listing's own claim about the plugin.

**The broadest entry point.** The plugin includes skills, each listed with a name and a description of when it should be used. The one with the most general description is `ask-how-others-handle-this`. It is meant for whenever the user asks any of the following about their business, work or career:

- what to do
- how to handle something
- whether to do it
- how others have handled it

**How formal the question must be.** A carefully framed request is not required for `ask-how-others-handle-this`. Its description says that it applies even to a casual question, and it gives "what do you think" and "should I" as examples. A user who describes a situation at work and then asks "what do you think" is therefore asking the kind of question that the skill is written for.